**Zoom Video SDK for Linux, raw data memory: it's only stack or heap, correct?**

Correct. The `ZoomVideoSDKRawDataMemoryMode` enum offers exactly two memory modes for raw data. `ZoomVideoSDKRawDataMemoryModeStack` is the stack mode, and `ZoomVideoSDKRawDataMemoryModeHeap` is the heap mode. The Linux API reference in the Zoom plugin of Anthropic's knowledge-work-plugins repository declares it this way:

```cpp
enum ZoomVideoSDKRawDataMemoryMode {
    ZoomVideoSDKRawDataMemoryModeStack,
    ZoomVideoSDKRawDataMemoryModeHeap
};
```

Watch the spelling when you type these names. `Stack` and `Heap` are attached directly to the enum name with no underscore, unlike values such as `ZoomVideoSDKResolution_720P` in the same SDK, where an underscore separates the suffix.